A developer is building a server-maintenance agent that runs shell commands and edits config files. A second agent tests a desktop app with mouse and keyboard. She assumed both needed the full desktop-control setup.

Tool versions released on the Claude API on February 24, 2025 separate the two. `bash_20250124` and `text_editor_20250124` have the same functionality as their previous versions but are independent of computer use, and neither requires a beta header. They suit the maintenance agent.

The desktop tester uses `computer_20250124`, the updated computer use tool. Its new command options include `hold_key`, `left_mouse_down`, `left_mouse_up`, `scroll`, `triple_click` and `wait`. This tool does require a beta header:

```
computer-use-2025-01-24
```